Priya maintains a repository of team add-ons for Claude Code. It has a `marketplace.json` and a `plugins/` folder holding several plugins. To try everything at once, she started Claude Code with the one-session loading flag aimed at the top of the repository. Nothing from `plugins/` showed up, and no error explained why.

The flag she used, `--plugin-dir`, loads a plugin for one session without installing it, and it expects one plugin's root directory: the folder containing `.claude-plugin/plugin.json` and component directories such as `skills/`. Given a marketplace root, Claude Code doesn't read `marketplace.json`, so the plugins under `plugins/` stay unloaded and the failure is silent.

Priya has two fixes. She can add the marketplace, or she can aim the flag at a single plugin's folder:

```bash
claude --plugin-dir ./plugins/my-plugin
```